"My geometry problem opens with AB=AC. Will that be swallowed as an option?" asks an olympiad coach who is about to paste a hard triangle problem into Claude Code.

It will not. The `/math-proof:siege` skill in the math-proof plugin accepts leading NAME=value settings, but it treats a leading token as mathematics when its left side is a single letter or not all capitals, or when its right side is not a whole number. In "AB=AC" the right side is not a whole number, so the token stays in the problem. The same goes for "n=3", "N=pq" and "f(x)=…". By contrast, MAX_ROUNDS=8 is a setting, since its name is all capitals and underscores and its value is a whole number. Any "=" further inside the problem statement is also mathematics, so later equations are safe.